**Python SDK: where does the caching switch go?**

*Using `anthropic` in Python. Want automatic prompt caching. Which argument?*

Pass `cache_control={"type": "ephemeral"}` straight to `client.messages.create`, at the same level as `model` and `messages`:

```python
client = anthropic.Anthropic()

response = client.messages.create(
    model="claude-opus-5-6",
    max_tokens=1024,
    cache_control={"type": "ephemeral"},
    system="You are a helpful assistant that remembers our conversation.",
    messages=[
        {"role": "user", "content": "My name is Alex. I work on machine learning."},
    ],
)
print(response.usage.model_dump_json())
```

That one argument turns on automatic caching, in which the Claude API sets the cache breakpoint (the end of the cached prefix) on the last cacheable block. The `system` value can remain a plain string. The final line prints the response's usage as JSON. On Amazon Bedrock (`bedrock-runtime`) a top-level `cache_control` is rejected with a 400 error.